To make clear what intellectual property license comes with work contributed by any person or entity, Anthropic, PBC needs a signed agreement on file from every Contributor to its Rust SDK. The document describes its protection as reaching three parties: the Contributor, the Company (its name for Anthropic, PBC) and the Company's users. This requirement appears at the opening of the Individual Contributor License Agreement v2.2, the CLA for the Anthropic SDK for Rust.